**Q: New to MCP events here. My server emits `deploy.completed`, and I'd like to fetch those for one region from a shell. What's the command, and what comes back?**

The MCP Inspector CLI does this with `events/poll`, on a modern connection, since the Events extension needs the 2026-07-28 protocol or later:

```bash
mcp-inspector --cli https://example.com/mcp --protocol-era modern \
  --method events/poll --event-name deploy.completed \
  --event-arg region=us-west1 --cursor "$CURSOR"
```

`--event-name` selects the event type, `--event-arg` passes an argument as `key=value`, and `--cursor` carries the cursor from your previous poll. The run prints four things: the events, the `cursor` to pass back next time, `hasMore`, which tells you to poll again now, and `nextPollMs`, which tells you when to poll next.